Which build file does a first Java project for the Claude API need? That depends on the build tool installed on the machine. Someone who works with Maven saves a `pom.xml`, while someone who works with Gradle saves a `build.gradle.kts`. The Claude API quickstart covers both paths to the Anthropic Java SDK. Whichever is picked, the tool must be on the `PATH`, and the JDK must be no older than version 25.